**Decision guide: four choices when building a RAG application on Claude**

Retrieval augmented generation (RAG) lets Claude draw on a knowledge base to answer questions specific to a business. Each decision below rests on the Claude Cookbook guide "Retrieval augmented generation" and its evaluation data, dated July 2, 2024.

**Which credentials do you need?**
- If you call the standard Claude API, `ANTHROPIC_API_KEY` applies.
- If you access Claude models through Amazon Bedrock, AWS credentials are required. Provide them directly or through AWS credential providers. The Anthropic key is not Bedrock's authentication method.

**Which model should answer?**
If responses feel slow, review the model choice, because matching the Claude model to your requirements is a key way to cut latency. Capabilities and performance characteristics vary across Claude models, so aim for the one that best balances speed with the capability your use case demands.

**How far should you protect the prompt against leaks?**
Set the risk that the prompt leaks against the price of preventing it. Protection adds complexity, and that complexity can degrade how well the model performs. The decision is a trade-off between those two factors.

**How strictly should answers be graded?**
The guide's recorded run offers one standard. There, Claude 3.5 Sonnet judged answers generated by Claude 3 Haiku and accepted those that retained the substance of the reference answer. Rewording and additional detail were tolerated on two conditions: no contradiction of the reference, and no missing critical information. An answer on prompt leaks passed this way. It added implementation context but described the same trade-off as its reference.